**Q: I'm new to this. I record long videos and want phone-shaped snippets for social media, but I never know which parts to use. Can VideoDB choose for me?**

Choosing is the job of the `vertical-shorts-and-reels` skill in VideoDB, a video plugin in the Claude marketplace. The skill turns a long video into vertical Shorts, Reels or TikToks, with the moments picked for the user. Its description says to use it when someone wants the best parts, highlights, funniest moments or strongest hooks found for them. You supply the long video and say which kind of moment you are after, such as the funniest ones, and the skill does the picking.